Letting a classroom robotics helper look up motor datasheets online seemed like a small change. The helper, on `claude-opus-5-6`, already had a client-side shell tool on the robot's onboard computer, and the developer added nothing else that runs code. Now some commands can't find the robot's configuration files.

On the Claude API, web search and web fetch enable code execution automatically. An application with its own shell tool therefore gains a second execution environment, Anthropic's sandboxed container, even though the developer never listed the code execution tool. Variables, files and state aren't shared with the robot, and `claude-opus-5-6` can sometimes use the wrong environment.

System prompt instructions matter especially in this setup. They should say that the shell tool serves the local system, files and data, that code execution is for general-purpose computation, that state doesn't persist between them, and that outputs must be included in later tool calls.